While testing a help desk for a software training company, a QA analyst named Mei sees two codes she doesn't recognize, 1002 and 1017, and needs proper labels for her bug tickets.

Her team's page-sharing feature runs on the Zoom Cobrowse SDK, which lets a support agent browse a web page together with a customer. The zoom-cobrowse-sdk skill, a reference skill inside the partner-built Zoom plugin for Claude in the anthropics/knowledge-work-plugins repository, gives both names. By its list, error 1002 is `SESSION_CONNECTING_IN_PROGRESS` and error 1017 is `SESSION_CANCELING_IN_PROGRESS`. Each is classed as a session error.

The names look alike because both end in `IN_PROGRESS`, so Mei copies them in full: connecting goes on the 1002 ticket and canceling on the 1017 ticket. She also attaches the matching entries from the skill's `troubleshooting/error-codes.md` so the developers can start there.